The PHP SDK for the Claude API can read a different folder from the Anthropic CLI (`ant`) in two situations. On Windows this affects versions before 1.11.0. On Linux and macOS with `XDG_CONFIG_HOME` set, it reads `~/.config/anthropic/`, as the Python, Java and Ruby SDKs do, while `ant` uses `$XDG_CONFIG_HOME/anthropic`. The SDK then misses the `ant auth login` profile or finds an older one, and a miss appears as a 401 or a credential error. Set `ANTHROPIC_CONFIG_DIR` to the `Config dir` shown by `ant auth status`.